`relay authenticated` is a message in the tunnel client's log of a Claude Enterprise MCP tunnel. It shows that Anthropic accepted the connect token. Searching the log for it is how you check the tunnel's connection. The expected output has two properties: the `relay authenticated` lines list your route names, and the log contains no `at capacity` line.